**Q: Commit-message Agent Skill: what would a bug-fix pair look like, and where does the format rule go?**

Write the input as a plain description of the change and the output as the finished message. The rule comes after the pairs.

````markdown
Input: Fixed bug where dates displayed incorrectly in reports
Output:
```
fix(reports): correct date formatting in timezone conversion

Use UTC timestamps consistently across report generation
```

Follow this style: type(scope): brief description, then detailed explanation.
````

Here `fix` is the type, `reports` is the scope, and the line about UTC timestamps is the detailed explanation. The full example Skill has three pairs before that closing style line. The other two produce `feat(auth): implement JWT-based authentication` and `chore: update dependencies and refactor error handling`.